A server suggests "sonnet" to the research notebook app that Elena maintains, and her app finds nothing, because it compares the suggestion with its model list using strict equality. She has started a hand-kept alias table.

The Model Context Protocol (MCP) recommends a simpler rule. In sampling, where a server asks the client to run a model through `sampling/createMessage`, the suggestion arrives as `ModelHint.name`, and the client SHOULD treat it as a substring of a model name:

- `claude-3-5-sonnet` should match `claude-3-5-sonnet-20241022`
- `sonnet` should match `claude-3-5-sonnet-20241022`, `claude-3-sonnet-20240229` and so on
- `claude` should match any Claude model

Elena can replace the equality test with a check that the model name contains the hint. Shorter hints match more models. `ModelHint` has been deprecated since protocol version 2026-07-28 (SEP-2577) and remains in the specification for at least twelve months.